**Our services are split across Go, Rust and C#. Is webhook signature verification built into each of Anthropic's SDKs?**

It is in Go and Rust, and C# is the one exception. For Claude Managed Agents webhooks (beta), every SDK except C# has a helper that verifies the signature and parses the event in one step. Its name is `unwrap()` in most languages, `Unwrap()` in Go and `verify()` in Rust.

The helper reports an error in two situations: the signature is invalid, or the payload is more than 5 minutes old.

Whichever language receives the request, every delivery carries the same three headers: `webhook-id`, `webhook-timestamp` and `webhook-signature`. Set `ANTHROPIC_WEBHOOK_SIGNING_KEY` to the `whsec_`-prefixed secret shown when the endpoint was created.